# Worked example: reviewing stacked branches in Claude Code 2.1.352

Suppose a developer has split one feature into three branches. The second is built on the first and the third on the second, and each has its own pull request. Branches arranged this way form a stack. Claude Code, Anthropic's agentic coding tool, gained a way to review one in version 2.1.352.

**Step 1: review the whole stack.** On the top branch, the developer runs:

```
/code-review --stack
```

One run covers that branch and the branches it is stacked on, and the findings come back grouped by branch.

**Step 2: post the findings.** Adding `--comment` sends each finding to the pull request of the branch it belongs to, so a bug in the first branch is reported on the first pull request.

```
/code-review --stack --comment
```

**Step 3: decide how much to see.** The same release changed what `/code-review` reports under particular conditions: in `claude -p` and in VS Code, on Opus 5.5 and Fable, below max effort. There the review looks for missed bugs and hides minor findings. A developer working in VS Code on Opus 5.5 who wants the hidden findings passes `--include-nits` or `--include-pre-existing`, which show them.

**Step 4: look at the changes.** If the work also touches a second repository that the developer brought into the session with `/add-dir`, `/diff` now has tabs for the session's repositories. Version 2.1.352 also made `/diff` work in a session started from a folder that holds several repositories.